A vendor's contract can fall short of a legal team's playbook in five labeled ways: Missing term, Weaker than standard, Weaker than fallback, Non-standard structure, or Unacceptable. Each deviation found during the term-by-term comparison is classified as one of these in the Gap field of its write-up. The classification is defined in vendor-agreement-review, a skill that Anthropic publishes in the commercial-legal plugin within the GitHub repository anthropics/claude-for-legal.